**"Your organization doesn't allow this SSH connection" (Claude Desktop)**

This error card points to the device's `sshHostAllowlist` setting, which lists the SSH hosts that the organization permits. The setting is unset, it is empty, or it lacks an entry for the host or for one of the jump hosts on the way to it. The card's details tell which case applies. In the connection test and on the "Couldn't connect to" card, the same error reads "Your organization's settings don't allow this connection".